**Must I send version or beta headers when retrieving a federation issuer?**

I'm writing a thin HTTP wrapper around the Claude API's Get Federation Issuer call. Since it's a beta endpoint, I assumed `anthropic-beta` was mandatory.

**Answer:** It's optional. `GET /v1/organizations/federation_issuers/{federation_issuer_id}`, which fetches a registered external OIDC identity provider, accepts two optional headers: `anthropic-version`, a string, and `anthropic-beta`, an array of AnthropicBeta values. A version header looks like this:

```
anthropic-version: 2026-10-21
```

What the call does require is authentication with an OAuth access token that has the `org:admin` scope. An Admin API key is not accepted.